# How to block a prompt with a Claude Code UserPromptSubmit hook

A `UserPromptSubmit` hook runs after a prompt is submitted to Claude Code and before Claude processes it. These steps make it reject the prompt.

**1. Pick a blocking method.** Print JSON with `decision` set to `"block"`, or exit with code 2. Leaving `decision` out lets the prompt proceed.

**2. Explain the block.** The user sees the `reason` string, and with exit code 2 the stderr text plays the same role. The reason stays out of Claude's context, except when the hook blocks Code Mode output on versions before v2.1.328.

**3. Put each field at the right level.** `decision` and `reason` are top-level, and the other fields belong in `hookSpecificOutput`:

```json
{
  "decision": "block",
  "reason": "Explanation for decision",
  "hookSpecificOutput": {
    "hookEventName": "UserPromptSubmit",
    "additionalContext": "My additional context here",
    "sessionTitle": "My session title",
    "suppressOriginalPrompt": true
  }
}
```

**4. Choose the optional fields.** With `suppressOriginalPrompt` set to `true`, the block message omits the prompt text, although the prompt can still appear in local files such as the session transcript and prompt history. `additionalContext` supplies a string that goes into Claude's context alongside the prompt. `sessionTitle` sets the session's title.

**5. Know the side effects.** A blocked skill or custom command never runs, and neither do the shell commands that the skill injects with `` !`<command>` ``.

An interrupt can coincide with a block. Pressing `Esc` during the check normally stops it, keeps the prompt from Claude, and returns text typed at the terminal to the input, where the hooks check it again on resend. If a hook blocks at that same moment, the block holds: its message appears and the text is not restored.